**I'm new to Claude and heard it can make visuals you can interact with during a chat. What would that look like in practice?**

Anthropic gave two examples when it announced Claude's in-line visualizations, in beta, on March 12, 2026. In the first, you ask Claude how compound interest works, and it gives you a curve to play around with. In the second, you ask about the periodic table, and Claude builds an interactive visualization in which you can click around for more details. In both cases the visual appears in-line, meaning inside Claude's response, and Claude builds it to help you understand the topic under discussion.